A designer at a ceramics studio is assembling a promotional email. She wants to confirm which account she is working in, see the products that the studio has in Klaviyo, and bring in a photo that already has a web address.

Three tools in the Klaviyo plugin on the Claude marketplace have names that fit those needs:

```
get_account_details
get_catalog_items
upload_image_from_url
```

`get_account_details` matches the account check, and `get_catalog_items` matches the product lookup. `upload_image_from_url` names a URL as the origin of the image, which suits a photo that is already online. It is the only image tool among the 24 on the Klaviyo listing, and account details and catalog items likewise have one tool each. The plugin is added through the "Add to Claude" link on its listing.